**`UntitledSingleSelectEnumSchema`**

`UntitledSingleSelectEnumSchema` describes a single-choice enum with no separate display titles in the meta-schema proposed by SEP-1330, a Model Context Protocol (MCP) proposal created 2025-08-11. It requires `type`, fixed to `"string"`, and `enum`, an array holding at least one string. `title` and `description` are optional strings, and additional properties are disallowed.

```json
"UntitledSingleSelectEnumSchema": {
  "type": "object",
  "properties": {
    "type": { "const": "string" },
    "title": { "type": "string" },
    "description": { "type": "string" },
    "enum": {
      "type": "array",
      "items": { "type": "string" },
      "minItems": 1
    }
  },
  "required": ["type", "enum"],
  "additionalProperties": false
}
```

The current MCP specification supersedes this historical record.